The Claude for Manufacturing artifact style guide, `shared/artifact-style.md`, tells the plugin's skills when to build an HTML page. A page is right when the user will refer back to the output, print it, take it into a meeting, or hand it to someone else. A data quality report, a morning production report, a ranked diagnosis and a scored comparison all qualify. For a single number or a one-line answer, the guide says to skip the page, because the chat reply is the deliverable.